**Q: I've run migrations before, so let me check my reading. In the Claude Code Migration Kit, if the same kind of translation bug keeps appearing, I change the rule instead of patching each file?**

That reading is correct. Every step of the Claude Code Migration Kit follows one doctrine: "you don't fix the code — you fix the process that produced the code."

The kit separates two kinds of failure. Individual failures get burned down by fixer agents, which work through them and repair them. Recurring failures are treated as evidence against a rule: they indict it, and the rule gets amended. A bug that shows up once goes to a fixer, while a bug pattern that repeats leads to a rule change.